**I'm new to leading AI work at a biotech. What should a first AI pilot be aligned with, according to Anthropic?**

Anthropic's "Enterprise AI Transformation Guide for Life Sciences" says a pilot should line up with two things: the organization's business objectives and its scientific priorities. AI adoption in life sciences starts with pilots that serve both. The stated goal is to find where AI delivers the most value while keeping risk to patient safety and compliance low. When you compare candidate projects, then, the guide has you weigh the value each could deliver against the risk it carries in those two areas.